Two years into running a home-repair channel, Anika doubts that the list of rival channels she tracks is still the right one. She wants it reviewed and wants newcomers spotted, but she intends to decide herself who gets added or dropped.

The `vidiq-competitor-watchlist` component of the vidIQ plugin for Claude addresses this. As its marketplace listing describes it, it audits an authorized YouTube channel's competitor watchlist, identifies direct competitors and format references, and discovers emerging channels.

On follow and unfollow changes, it can do two things: propose them, or execute the ones that are explicitly approved. Anika can therefore have her authorized channel's watchlist audited, read the proposed follows and unfollows, and give explicit approval only to the changes she wants carried out.